To change how long an idle session's files are retained on a Docker Compose deployment of self-hosted Claude Managed Agents, write a duration in days (`30d`) or hours (`12h`) into `.env` under `CMA_SANDBOX_WORKSPACE_KEEP`:

```
CMA_SANDBOX_WORKSPACE_KEEP=12h
```

A separate timer governs the running sandbox, which by default stays up for 1 minute once a turn finishes. That period is adjusted in the same file through `CMA_SANDBOX_MAX_IDLE`.